**Getting one summary per chunk, with a swappable summarizer**

Before partial summaries can be merged, every chunk of a long text needs a summary of its own. A Python list comprehension produces them:

```python
chunk_summaries = [
    guided_sublease_summary(chunk, model="claude-haiku-5-5", max_tokens=max_tokens)
    for chunk in chunks
]
```

The summarizer called here is interchangeable: `basic_summarize` or another summarization function works for this step too, in place of the sublease-specific one. These lines come from the Claude Cookbook's "Summarization with Claude" guide of August 7, 2024, where they sit inside the function `summarize_long_document(text, max_tokens=8192)`.